A DevOps lead at an API customer confirmed last week that **Allow Claude Code metrics logging** is on in the Claude Console, yet the Claude Code dashboard at platform.claude.com/claude-code remains empty.

The next thing to check is whether sessions have opted out of telemetry, because an opted-out session doesn't report usage. Three variables do this:

- `DISABLE_TELEMETRY`
- `DO_NOT_TRACK`
- `CLAUDE_CODE_DISABLE_NONESSENTIAL_TRAFFIC`

She should search the organization's managed settings for them and have developers look through their own environments and settings files. When one of the variables turns up and she wants those sessions to report usage, the fix is to unset it.